**Some of my assistant replies contain no thinking at all. Are those skipped when the API works out which turns' reasoning to preserve?**

No, they are counted. In the `clear_thinking_20251015` strategy of Claude API context editing (beta, header `context-management-2025-06-27`), the N in `keep: {"type": "thinking_turns", "value": N}` covers turns without thinking blocks, and it also covers the assistant turn in progress.

Take a conversation with three finished assistant turns: A has thinking, B has thinking and C has none. A new user question then opens turn D. With a value of 3, the last three turns are B, C and D. B's thinking stays and A's is cleared, even though C had no thinking to preserve.

```python
{"type": "clear_thinking_20251015", "keep": {"type": "thinking_turns", "value": 3}}
```